# Diagnosing Video Faults in a Zoom Video SDK for Windows App

The partner-built Zoom plugin for Claude includes a `video-sdk/windows` skill that pairs six common video symptoms with a cause and a fix. The skill distinguishes two rendering approaches: the Canvas API, which displays video in a window through `subscribeWithView`, and raw data, where the app processes YUV420 frames. The questions below sort the symptoms.

**Is video not showing at all?** According to the skill, the app has not called `startVideo()`. Add `videoHelper->startVideo()` to the `onSessionJoin` callback.

**Is the right person in the right place?** If your own video is missing, you subscribed to the wrong user, and `session->getMyself()` gives the user for self video. If you appear among the remote participants, self was never filtered out. Guard each remote subscription:

```cpp
if (user != myself) {
    SubscribeToUser(user);
}
```

Here `SubscribeToUser` is a helper from the skill's sample class that subscribes a user's video canvas to a window.

**Does the picture show artifacts or tearing?** The skill attributes both to use of the Raw Data Pipe and advises a switch to the Canvas API.

**Is performance poor?** The stated cause is YUV conversion running on the UI thread. Two remedies are offered: adopt the Canvas API, or keep the conversion and move it to a worker thread.

**Does the video freeze?** Freezes point to Windows messages going unprocessed. The skill's remedy is a message pump added to the main loop.